With one afternoon to reduce the cost of a tool-heavy logistics agent on the Claude Messages API, Hannah has to pick what to try first.

Prompt caching comes first because it takes one line. It stores a repeated request prefix so that rereading costs far less. In Python:

```python
TOOLS[-1]["cache_control"] = {"type": "ephemeral"}
```

In a September 2026 Claude Academy demo on `claude-sonnet-5`, caching 14 tool definitions (3,305 tokens) cut total input cost for eight questions from $0.0554 to $0.0154. Results may differ on newer models.

Next she tests programmatic tool calling, where Claude's script calls the tools through the code execution tool and Claude reads only the printout. She runs some usual traffic with and without `allowed_callers`, the field marking tools the script may call, and compares billed input tokens. It helps little when Claude must reason over each result, and Claude Haiku 4.5 doesn't support it.